New work can begin on an SSH host while Claude Desktop is disconnected, for instance because a background command ended or a `/loop` task came due. The cause is the idle Claude Code engine of an SSH remote session, which is able to open a turn on its own. A turn is Claude's work up to the end of its response. The engine reaches the idle state after a disconnect by completing the turn in progress or by halting at a permission prompt.